**Q: `model_context_window_exceeded`: is that a real stop reason? My Python code doesn't handle it.**

It is real. A stop reason is the value that says why a response ended, and `model_context_window_exceeded` was added as a new one in version 0.119.0 of the Anthropic Python SDK, released on 2026-07-23. As its name says, it refers to the model's context window being exceeded. If you wrote your stop-reason handling against an SDK release older than 0.119.0, that explains why the value is missing from your code. Add a case for it, spelled exactly `model_context_window_exceeded`.